# Code review: wrong page type on a Go usage and cost exporter

A pull request adds an exporter built on the beta analytics methods of the Anthropic Go SDK (`anthropic-sdk-go`). In the snippets, `client` is the SDK client, `ctx` is a `context.Context`, and `query` is an `anthropic.BetaOrganizationAnalyticsUsageReportListParams`.

```go
var page *pagination.PageCursor[anthropic.BetaAnalyticsUsageItem]
var err error
page, err = client.Beta.Organization.Analytics.UsageReport.List(ctx, query)
```

**Comment 1: the page wrapper is wrong.** The SDK uses two paginated wrapper types for organization analytics. `pagination.PageCursor` comes back from Summaries, Users, Apps.Chat.Projects, Projects, Connectors, Plugins, Skills and Artifacts. `pagination.ReportPageCursor` comes back from Usage, Cost, UsageReport, UserUsageReport and CostReport. This call is in the second group.

**Comment 2: the item type belongs to another method.** `BetaAnalyticsUsageItem` is what `Analytics.Usage.List` returns from GET /v1/organizations/analytics/usage, given `anthropic.BetaOrganizationAnalyticsUsageListParams`. `UsageReport.List` calls GET /v1/organizations/analytics/usage_report, and its items are `BetaAnalyticsUsageReportTimeBucket`.

```go
var page *pagination.ReportPageCursor[anthropic.BetaAnalyticsUsageReportTimeBucket]
var err error
page, err = client.Beta.Organization.Analytics.UsageReport.List(ctx, query)
```

**Comment 3: expect the same split when adding cost.** `Analytics.Cost.List` takes `anthropic.BetaOrganizationAnalyticsCostListParams`, sends GET /v1/organizations/analytics/cost and returns `*pagination.ReportPageCursor[anthropic.BetaAnalyticsCostItem]`. `Analytics.CostReport.List` takes `anthropic.BetaOrganizationAnalyticsCostReportListParams`, sends GET /v1/organizations/analytics/cost_report and returns `*pagination.ReportPageCursor[anthropic.BetaAnalyticsCostReportTimeBucket]`.

Across those four methods, Usage and Cost return types ending in `Item`, while UsageReport and CostReport return types ending in `ReportTimeBucket`. Please rename the exporter's variables so that a reader can tell which of the four endpoints feeds each one.